Grace is designing a project-board widget for her agency's Claude connector. Her server labels each board with an ordering value so that older boards can turn themselves off. She has begun drafting a separate lookup table to remember which value went with which board in a conversation.

MCP App instance supersession already records that pairing. When Claude calls an MCP App tool, the tool result is stored in the conversation transcript. The election key, a `{createdAt, seq}` pair minted by the server, travels inside that result's `structuredContent` field, the typed JSON payload slot of an MCP tool result. The key is therefore written into the transcript at the moment of the tool call.

Grace's server only has to return the key with the board data. Her widget reads the key from the SDK's `toolresult` event and broadcasts it if that event carries it.